A design studio's project lead has just had the Zoom plugin set up for Claude and wants meeting outcomes and loose notes kept as documents in Zoom. He is unsure how to phrase a request.

The plugin, a partner-built one in Anthropic's knowledge-work-plugins repository, gives three sample prompts in its "Create a Zoom Doc" example:

- "Create a Zoom Doc with the action items from today's planning meeting."
- "Search for the product review and publish the recap as a Zoom Doc."
- "Turn these Markdown notes into a Zoom Doc."

The first two draw on meetings, and for meeting content the example says to use the Zoom MCP retrieval tools first, showing `search_meetings` and `get_meeting_assets`. The third starts from notes the project lead already has. All three end in a Zoom Doc, created with `create_file_with_content` on the `zoom-docs-mcp` server.